After two hours of back-and-forth with Claude Code on a grant-reporting script, Elena runs `/context` and reads `Context is 94k tokens past the 200k-token compaction window — run /compact to reduce usage.` She still needs the decisions made earlier in the conversation and was about to copy them into a text file by hand.

Claude Code has a command for that. In a multi-turn conversation like hers, `/compact` summarizes the earlier turns and frees space, so she can continue in the same session. If she had finished the script and wanted to begin unrelated work, `/clear` would be the better choice, because it starts fresh. A compaction window, such as the 200K boundary on 1M-context models, can be lower than the model's context window, so her requests may still go through in the meantime.